Once prompt caching is on, what saves the most for an agent that runs with nobody watching? On Claude Platform, among the levers that lower cost without lowering quality, the next one in size is batching. A recurring triage pass over bug reports, a backfill, or an evaluation run can accept a turnaround of up to 24 hours, which qualifies it for the 50% discount of the Batch API.